**Q: I know the June 2024 Claude Sonnet 3.5 is dead, but the October one still works, doesn't it? What else went in 2025?**

The October version is gone as well. Both Claude Sonnet 3.5 versions, `claude-3-5-sonnet-20241022` and `claude-3-5-sonnet-20240620`, were retired together on Oct 28, 2025.

Three more models went earlier that year, all on Jul 21, 2025: Claude Sonnet 3 (`claude-3-sonnet-20240229`), Claude 2.1 (`claude-2.1`) and Claude 2.0 (`claude-2.0`).

None of these five is available on the Claude API, Claude Platform on AWS, Claude Models on Google Cloud (Anthropic managed) or Microsoft Foundry, the platforms these dates cover. Amazon Bedrock and Claude Models on Google Cloud (Google managed) keep schedules of their own. The current Sonnet is `claude-sonnet-5-6`.